Three requests landed on Dmitri's desk at a startup in one morning. A colleague wanted to talk through the wording of an announcement, an engineer needed help fixing a script, and the founder wanted a brief pulled together from Slack and Google Drive. Each asked him which of Anthropic's tools to open.

The Claude Cowork product guide, published by Anthropic on June 5, 2026, includes a product matrix for understanding when to use what tool. It assigns chat to conversational drafting, Claude Code to coding, and Claude Cowork to cross-app knowledge work. Applied to Dmitri's morning, the announcement wording goes to chat and the script goes to Claude Code. The founder's brief goes to Claude Cowork, Anthropic's knowledge work agent, since the job spans connected apps and ends in a deliverable.